An accounts assistant at a catering firm has a billing list for the afternoon: bill one customer, look up an earlier bill, issue a credit for a cancelled order, and update the state of a bill from a vendor. She wants to know which of these Claude has tools for.

The firm uses Qonto, and the Qonto plugin in the Claude marketplace connects its account to Claude through Qonto MCP. Client invoices have four tools: `create_client_invoice`, `get_client_invoice`, `change_client_invoice_status`, and `delete_client_invoice`. Supplier invoices have `change_supplier_invoice_status`. Credit notes have `create_credit_note` and `get_credit_note`.

Her new bill maps to `create_client_invoice`, the lookup to `get_client_invoice`, the credit to `create_credit_note`, and the vendor update to `change_supplier_invoice_status`. Each action uses the access she already has in the Qonto app.